**Which token settings can get a Claude API request rejected outright with a 400?**

Two mistakes do it. One is setting `max_tokens` higher than the chosen model's limit. The other arises in extended thinking, where `budget_tokens` sets the thinking budget: a `budget_tokens` equal to or greater than `max_tokens` fails validation, so keep it strictly lower. With `max_tokens` at 6000, a budget of 6000 is refused.

On Claude Opus 5.6, Claude Sonnet 5.6, Claude Opus 5.5, Claude Opus 5, Fable 5/5.1/5.2, Opus 4.8 and Opus 4.7, `thinking: {type: "enabled", budget_tokens: N}` is removed and returns 400 regardless of the number. Use `thinking: {type: "adaptive"}` on those models.